Two pieces of engineering stand between a developer and prompts that give Claude only the relevant parts of a document. Something has to divide the documents into chunks in advance, and something has to search those chunks to locate the ones that fit each user question. This preprocessing step and this search mechanism are the added complexity that comes with adopting Retrieval Augmented Generation (RAG).